**The probe's default output cap and its cost estimate**

`drop_block_probe.py`, the Python script that replays captures to test preserved thinking on Claude API models such as Claude Fable 5.1, limits `max_tokens` to 16 by default. Whether a thinking block still matches its preceding conversation is settled before the first output token, so long answers add nothing to the verdict. A `/v1/messages` replay is still paid. Estimate it as the number of requests multiplied by their input size at current rates, fetching those rates instead of recalling them, and get the budget approved before the first run.